# How to Set Up the Command Channel in the Zoom Video SDK for Web

The command channel carries custom messages between participants in one Zoom Video SDK session. The steps below follow the working Web example in the Zoom plugin of Anthropic's knowledge-work-plugins repository, and their order matters.

1. Import the SDK and create a client with `ZoomVideo.createClient()`.
2. Initialize the client with `client.init`.
3. Join the session with `client.join`, passing the topic, the JWT and the user name.
4. Call `client.getCommandClient()` to activate the channel.
5. Register listeners for `command-channel-status` and `command-channel-message`.

```javascript
import ZoomVideo from '@zoom/videosdk';

const client = ZoomVideo.createClient();

await client.init('en-US', 'Global', { patchJsMedia: true });
await client.join(topic, jwt, userName);
const cmdClient = client.getCommandClient();

client.on('command-channel-status', (status) => {
    if (status) {
        // Safe to send commands now
    }
});

client.on('command-channel-message', (payload) => {
    const message = payload.text;
    console.log('Received:', message);
});
```

Steps 4 and 5 must come after step 3, because the command channel subsystem is not active until a session has been joined. A `command-channel-message` listener placed between `client.init()` and `client.join()` will receive no messages. Step 4 also cannot be skipped: if `getCommandClient()` is never called after joining, the channel may never connect, and `command-channel-status` will never fire.

Each listener receives something different. The status listener runs whenever the connection state changes and gets a boolean, which is true when the channel is connected and commands can safely be sent, and false when it is disconnected. The message listener runs when another participant's command arrives. Its payload holds `payload.text`, a string with the command content, and `payload.senderId`, a number that is the sender's user ID.